To grant or deny only Files API access on Claude Platform on AWS, spell out four IAM actions under the `aws-external-anthropic` prefix: `CreateFile`, `GetFile`, `ListFiles`, and `DeleteFile`. A suffix pattern gets this set wrong in two directions. It leaves out `ListFiles`, which has a trailing "s". It also pulls in `CreateUserProfile`, `GetUserProfile`, `UpdateUserProfile`, and `DeleteUserProfile`, because action matching ignores case and the last four letters of "Profile" are "file". The pattern to avoid is `aws-external-anthropic:*File`.